**How much of a refused request may be edited on retry?**

When moving a refused Claude API turn to another model with a resumption token, a developer may want to adjust more than `resumption`. The allowance equals the one for a fallback credit retry. Some fields may take new values, and others may be dropped but not introduced. The two groups are the "Can change" row and the "Can be removed, not added" row of the fallback credit "Fields that must match" table, which Resumable Messages (beta) reuses for its retries.